Testing a desktop app for a community choir's remote rehearsals, a QA analyst types letters into the field where singers enter the ID of the Zoom call. The app passes the text straight along in its request to join. Should the app have caught the bad input first?

One of the operational checks in the Join Meeting Pattern for the Electron Meeting SDK covers this case: "Validate meeting number format before SDK call." The pattern belongs to the partner-built Zoom plugin in Anthropic's knowledge-work-plugins repository on GitHub. The meeting number is collected in the first step of the pattern's flow, and the join/start meeting API is called in the third, so the format check sits between them. The analyst's bug report can ask that the app validate the number's format before making the SDK call.